**Two clearing strategies, two levers on the prompt cache**

Context editing on the Claude API (beta `context-management-2025-06-27`) offers two server-side strategies, and each gives the developer a different parameter for managing its effect on prompt caching.

| Strategy | Effect on the cache | Lever |
| --- | --- | --- |
| `clear_tool_uses_20250919` (tool result clearing) | Cached prefixes are invalidated when content is cleared | `clear_at_least` |
| `clear_thinking_20251015` (thinking block clearing) | Preserved while thinking is kept; invalidated from the point of clearing | `keep` |

For tool results, the question is how much to remove per clearing. Setting `"clear_at_least": {"type": "input_tokens", "value": 5000}` ensures that a minimum number of tokens goes each time, so the lost cache buys a meaningful amount of space.

For thinking blocks, the question is whether to remove them at all. Thinking from earlier assistant turns that stays in context leaves the cache intact, which permits cache hits and lowers input token costs. Thinking that is cleared frees room in the context window and breaks the cache where the clearing takes place. The `keep` option expresses the choice in one of two forms. `{"type": "thinking_turns", "value": N}` retains thinking for the last N assistant turns, where N has to be greater than 0, and the string `"all"` retains every block.

An application that ranks cache hits above window space sends this through the Python SDK's `client.beta.messages.create(...)`:

```python
betas=["context-management-2025-06-27"],
context_management={
    "edits": [{"type": "clear_thinking_20251015", "keep": "all"}]
},
```

When window space is the scarcer resource, a small N is the fitting value.